To list Zoom users with pagination, a client sends a GET request carrying the header `Authorization: Bearer ACCESS_TOKEN`. The sample call sets `page_size` to 300 and `status` to `active` in the query string.

```bash
curl "https://api.zoom.us/v2/users?page_size=300&status=active" \
  -H "Authorization: Bearer ACCESS_TOKEN"
```

This Zoom REST API call is the "List Users with Pagination" example in `build-zoom-rest-api-app`, a skill of the Zoom plugin in Anthropic's knowledge-work-plugins repository.